A procurement lead at a consulting firm is filling in a product comparison sheet and needs to know which language models sit behind an automation tool, and whether harder jobs get a stronger one. For Tasklet, the answer at the time of Anthropic's case study was that every LLM call in the product went to a Claude model. Two models shared the work. Users running standard business workflows used Claude Sonnet 4.6. Those tackling complex, multi-step reasoning could step up to Claude Opus 4.6 with extended thinking. On her sheet, that means one model provider and two tiers, with the Opus option available as a step up for complicated tasks. She should date the entry, because the model names reflect Tasklet's setup when the case study was written.